**`wait_20261101` entry: two fixed fields, two optional ones**

`wait_20261101` is the fixed `type` of the Claude API wait tool, which gives Claude a way to wait for the result of an async tool call. Its `name` is fixed too: always `wait`. The optional `max_wait_seconds` gives the longest that one wait can last, as an integer number of seconds from `1` to `86400`. The API tells Claude that value without enforcing it, so the application applies the limit. The optional `cache_control` works as on any tool.

```json
{ "type": "wait_20261101", "name": "wait", "max_wait_seconds": 600 }
```